**What do I need in order to connect Jitter to Claude, and how much access does it get?**

You need a Jitter account. To set up the Jitter connector from the Claude marketplace, you sign in with OAuth, the standard that lets you authorize one service to access another, and approve access to your files. That approval includes write access, which Claude needs in order to create and edit designs in the Jitter motion design platform. As for scope, the connector's listing states that "Claude only acts on files in your account." The grant therefore goes beyond viewing, and by the listing's account it is confined to your own account's files.